One setting has to come out of a Claude Managed Agents agent's `model` object during a move to Claude Fable 5.2 or Claude Mythos 5.2: `speed: "fast"`. Its removal concerns the agent, since code that calls the Messages API can use fast mode with both models. Developers who count on Priority Tier should know that `claude-fable-5-2` and `claude-mythos-5-2` are both unsupported there.